# Troubleshooting: Claude Code usage isn't grouped under the Project

**Symptom.** You set `attributionProject`, the Claude Code key that names a claude.ai Project for your organization's usage reports, but your usage doesn't appear under that Project. The key needs v2.1.305 or later, a Claude Enterprise plan and eligibility for Project tags.

**Read the startup line.** Start an interactive session and look for the line that names the Project and the settings file it came from. When it shows a UUID, confirm that the UUID matches the address of a Project you can open. The absence of this line in a `claude -p` or SDK run tells you nothing, because those runs never print it.

**Check the session.** Claude Code sends the Project to Anthropic only when all four conditions hold:

- You signed in with your claude.ai account.
- Claude Code uses the Anthropic API provider itself. An LLM gateway, a Claude apps gateway or a custom `ANTHROPIC_BASE_URL` fails this test, as does a setup for Amazon Bedrock, Claude Platform on AWS, Google Cloud's Agent Platform or Microsoft Foundry.
- The session isn't a cloud session. Cloud sessions have their own rule.
- `CLAUDE_CODE_ATTRIBUTION_HEADER` isn't set to `0`.

**Check folder trust.** If the key lives in a repository's own settings files, Claude Code uses it only when you trust the repository's folder, or a folder above it whose trust covers it. For `claude -p` and SDK runs, that trust has to be in place before the run, directly or through a higher folder.